A platform engineer at a retailer supports several teams whose products call Claude: search, returns chat, and catalog copywriting. He wants visibility into those calls and has been filing tickets asking each team to add logging code, with slow results.

OpenTelemetry API tracing for the Claude API takes a different route. Its setup consists of adding a destination, either in the Claude Console or with the Admin API, and it covers any client. The Claude API then supplies traces, each the full record of a request, for viewing in the company's observability platform. API tracing requires Admin permission, so he needs that permission or help from someone who holds it. Combining API tracing with SDK tracing also requires Admin, while SDK tracing alone requires none. API tracing works on the Claude API, Claude Platform on AWS, and Claude Models on Google Cloud (Anthropic managed).